Failing to meet any one of five conditions, for example the requirement that the font files be distributed under no other license, makes the font license null and void. That consequence is stated in the termination clause of the SIL Open Font License Version 1.1, the license that covers the third-party fonts listed in the notices file of Anthropic's anthropics/skills GitHub repository.